# Glossary of Console labels in EFS customer-owned storage

These Claude Console labels appear while you connect an Amazon S3 bucket for Enterprise Frontier Safeguards (EFS), a beta feature, and attach it to a workspace.

**"Another organization's External Storage".** This is the start of a failed check's message. An External Storage is Anthropic's record of a bucket. In **Test setup**, the check fails if a different Anthropic organization has used part of your setup, or if a different AWS account is using the bucket name. Storage destinations of a deleted organization can count too. If another organization has used your AWS account, you can keep the account: confirm that the deployed file is the one the dialog gives for this bucket, and test again.

**Connect storage.** This dialog supplies the setup file and tests the setup. Start here when you need a new bucket name, with its own key and roles, to clear the check above.

**Finish setup.** Found in **Storage destinations**, this button resumes a setup after you closed the dialog. Click **Test setup** next. It retains the AWS account and bucket name that you entered, so it can't be used to switch names.

**Ineligible.** The **Enterprise Frontier Safeguards** card might show this when your organization's policy requires Anthropic Human Review. Ask an admin to change the policy.

**Not copied to your storage.** On Claude Platform, this is a choice under **Safety Case and Transcript storage**. Selecting it lets you save **Sealed Safety Data storage** alone. If it's absent, contact your Anthropic account team.

**Test again.** Click this after a fix while the dialog is still open. Tell your account team if the test keeps failing.